**Q: Xero vs MYOB for tax-season-organizer. Same coverage?**

No. In this skill from Anthropic's small-business plugin, Xero supports both modes. It supplies the profit and loss report (P&L) for quarterly estimates and bills and payments by contact for the payee list. For a US organisation it also offers a 1099 report summary, which delivers the expected output of 1099 prep in one read. MYOB is narrower: it is read-only, P&L only, and covers three financial years of history. It has no contractor or vendor payee detail, so it feeds the quarterly estimate and plays no part in 1099 prep.